**Why an organization cannot enable a product in Claude for Government**

An organization owner in Claude for Government may find it impossible to switch on Claude Desktop, Claude Code, or Claude for Microsoft 365 for their members. One cause is the tenant level, since a product the tenant has turned off stays off for the organization. While an application's switch is off, the members it covers are blocked from that application. These switches are the **Claude Desktop**, **Claude Code**, and **Claude for Microsoft 365** settings under **Product availability** on the **Config** page.